**We're looking at the High-risk Use option in Anthropic's Life Sciences Verification Program. I assumed it's a team-wide upgrade that any verified organization can get for Claude Mythos. Is it?**

Both parts of that assumption are mistaken. High-risk Use is an add-on grant for a single project, and it renews every six months. The team-wide grant is Standard Use, which covers most life science work and renews yearly. Availability for Claude Mythos is also restricted: Anthropic limits High-risk grants for Claude Mythos to a small set of organizations, so being verified does not mean your organization will receive one. These terms come from Anthropic's September 17, 2026 announcement, when the program opened in beta to teams and institutions.